Eleven customer signals about parts waits lead to "Order parts before the tech leaves." Six signals about scheduling lead to "Confirm every job the day before." The highest-value customer who has gone quiet, whose review is also dragging the Google average, leads to "Call Dana R." Each action for the week points back to a finding earlier in the report. These three items close the Okonkwo Mechanical example report of the review-reputation skill in Anthropic's small-business plugin.